**What remains after the session: a timeline for async tools in Claude Managed Agents**

Follow one session that uses async tools (beta), the Claude Managed Agents feature that keeps the agent responsive while tool calls run, and watch what happens to its record.

**9:00.** An app creates a session with async tools turned on and asks the agent to run a slow test suite.

**9:02.** The tests are still running. The app asks for a draft changelog, and the agent answers without waiting for the suite to finish.

**9:15.** The results arrive and the agent reports them.

**The next week.** The transcript is still stored. A session is a stateful resource, and its transcript persists until the developer deletes it. Finishing the task doesn't remove it.

The data handling terms for the feature state this alongside two eligibility statuses. For zero data retention (ZDR), the status is "Not eligible". For HIPAA, the status is also "Not eligible". Three endpoints are named as applicable:

* `/v1/agents`
* `/v1/sessions`
* `/v1/environments`

A single exception exists, and it is narrow. Self-hosted Managed Agents under Legacy ZDR is the one arrangement in which async tools are eligible for zero data retention. Both parts of that phrase matter: it covers self-hosted Managed Agents, and it covers them under Legacy ZDR. The exception concerns ZDR alone. No matching exception is listed for HIPAA, so the HIPAA status stays "Not eligible" in that arrangement as well.